To stop her Claude login from going stale, a developer of a poetry-workshop feedback tool scheduled `ant models list` to run every morning, hoping that regular activity would keep it alive. One day the `ant` CLI, Anthropic's command-line client for the Claude API, started failing authentication anyway.

The scheduled call could never have prevented this. The profile that `ant auth login` saves relies on a refresh token, and refresh tokens eventually hard-expire. Their lifetime does not slide forward with use, so a busy profile runs out just as an idle one does.

When a profile that used to work begins failing authentication, sign in again before debugging anything else:

```sh
ant auth login
```

For a named profile, add `--profile <name>`. Developers using the Ruby gem should first check the Ruby SDK's own guidance on this failure.